Following a renovation, a space planner at a regional bank wants the new third-floor layout to appear in Zoom. The contractor scripting the change assumes that upload, download and removal share one address.

They don't. The Zoom plugin's Rooms API reference (`rooms.md` in anthropics/knowledge-work-plugins) shows three different paths for workspace floor maps:

```
POST   /workspaces/floormap/files
GET    /workspaces/locations/{locationId}/floor_map
DELETE /workspaces/{locationId}/background
```

The POST call, `AddOrUpdateAWorkspaceFloorMap`, serves for both adding and updating a floor map. The GET call, `Getlocationfloormap`, retrieves the floor map of a workspace location. The DELETE call, `DeleteWorkspaceFloorMap`, removes it, and its path ends in `background`. The wording differs as well: `floormap` in the first path and `floor_map` in the second. The GET and DELETE paths both take a `{locationId}`, but only the GET path includes the `locations` segment.